**Checking Claude's connection status from Slack**

Someone who wants to see the state of their connection to the Claude app in Slack can do it without leaving Slack. The starting point is the Slack sidebar, where the app appears as **Claude**. Selecting that entry opens the app, and the connection details are displayed on its **Home** tab.